**Choosing where a Claude Code shortcut applies**

A shortcut meant for the whole Claude Code app goes in a keybinding block whose context is `Global`, while one for the main chat input belongs under `Chat`. Keys for an open autocomplete menu use `Autocomplete`, and keys for Ctrl+R history search use `HistorySearch`. Permission and confirmation dialogs fall under `Confirmation`. A `Blocked by auto mode` prompt, or a permission prompt that can be reported as unwanted, is covered by `PermissionPrompt`. While a foreground task runs, the context is `Task`, and inside the transcript viewer it is `Transcript`.